**Running more than one team on Claude Team plans**

A company that wants two separate Claude teams, for example one for design and one for engineering, can have them. The way to get several teams is to buy several Team plans. To set up an additional Team plan, go straight to the team creation page and start by giving the team a name. Buying several Enterprise plans works differently and goes through Sales.